Ingrid keeps the dependency inventory for a software company, recording the license of every package that the teams use. An old row lists Anthropic's TypeScript library as MIT, while a teammate insists that it is Apache, and she wants the entry to be right.

Each of them has part of the answer. The Anthropic SDK for TypeScript (`@anthropic-ai/sdk`) is licensed under the Apache License, Version 2.0. The project changed to that license from the MIT License, and two things remain under MIT: versions released before the change, and third-party contributions merged before the change.

Ingrid records Apache 2.0 as the project's license and notes both exceptions. For each team she checks whether the installed version was released before the change, since such a version stays under MIT. Even for later versions, she notes that third-party contributions merged before the change keep their MIT terms.